**I opened my Claude Code settings and found a `minimumVersion` line that I never typed. Did something go wrong?**

Probably not, because Claude Code can add that key itself. When you change the update channel from latest to stable in `/config`, it asks whether to allow a downgrade or remain on the version you have. Choosing to stay makes Claude Code write `minimumVersion` for you. That key keeps background auto-updates and `claude update` from installing any version below the one it names.

You don't have to delete the line by hand if you return to the newest releases. Switching the channel back to `"latest"` in `/config` causes Claude Code to clear the key.